The kind of work a Claude Agent SDK agent does points to its reasoning level. File lookups and directory listings need minimal reasoning and quick replies, which is `"low"`. Routine edits and standard tasks fit the balanced `"medium"`. Refactors and debugging call for thorough analysis, so `"high"`. Coding and agentic tasks can use the extended depth of `"xhigh"`, provided the model supports that level. Multi-step problems that require deep analysis get the greatest depth with `"max"`. All five strings are values of the `effort` option in the Python and TypeScript SDKs, and the option only applies on models that support it.